The team behind a genealogy research app assumes that a customer who wants to stop paying for Claude usage has to go through the app's own cancel screen, so that screen is the only place where the database marks billing as ended.

That assumption fails with Linked billing, where a customer's Claude organization pays for requests from your app. A customer can unlink your app at any time from their Linked platforms page, `platform.claude.com/keys/linked-platforms`, and Anthropic doesn't tell your app. The app has to find out for itself by checking the customer's link status with `GET /v1/user_profiles/{id}`: after a refused request, before billing, or on a schedule.

Linked billing belongs to Claude Platform OAuth, a Beta Service. Its endpoints, parameters and behavior can change during the beta, and it might not be suitable for production use.